# Managed MCP lists and the servers users add to Claude Desktop

An administrator controls Model Context Protocol (MCP) servers with two managed lists: `allowedMcpServers` names what is permitted and `deniedMcpServers` names what is blocked. Users of Claude Desktop can bring their own servers, either in `claude_desktop_config.json` or as desktop extensions, and the lists reach those servers only under certain conditions.

## Default coverage

Out of the box, Claude Desktop compares both kinds of user-added server with the two managed lists in local Code tab sessions. Chat and Cowork are not checked. This behavior requires Claude Desktop v5.1231.0 or later.

## Changing the coverage

The `desktopMcpServersListScope` setting moves that boundary. It can extend the check of `claude_desktop_config.json` servers to Chat and Cowork, or it can narrow local Code tab sessions so that only the denylist applies there. The setting belongs in managed settings sources only.

## What the lists need

Two requirements must both be met before the lists cover these servers.

The first concerns entry types. A server is allowed by a `serverCommand` entry, which matches the command that starts it. A `serverName` entry allows it only when the allowlist holds no `serverCommand` entries at all. For denying a server, either kind of entry works.

The second concerns placement. The lists, together with `allowManagedMcpServersOnly` (the setting that makes the managed allowlist the only one that counts), have to be in the highest-ranking managed settings source. Claude Desktop ignores them when they come from a `policyHelper` or from a gateway policy.

## A timing gap

Lists delivered as server-managed settings have to be fetched first. If a session begins before Claude Desktop has fetched them, that session can receive servers the lists block.